New hires at a small agency often run the team's TypeScript app before setting up their access to the Claude API. The lead developer, Hannah, wants the app to detect that case and print setup instructions, without matching on the wording of an error message.

The Anthropic TypeScript SDK has a named error for this. Version 1.17.0 (2026-12-03) made the client throw `CredentialsError` when no credentials are found. Hannah upgrades to 1.17.0 or later, catches `CredentialsError` in the app, and prints her instructions from there.

While upgrading, she notes two API additions from the same release. One was the `organization_url_fetch_disabled` error code, which she adds to the app's error handling. The other was the beta analytics list of projects in the new projects experience, which she passes on to the colleague who builds usage dashboards.